# Reading a 400 message as a set of instructions

Many `invalid_request_error` responses from the Claude API name their own remedy. Four examples show how much a developer can learn from the message text alone.

**It names the replacement setting.** Claude 4.7 and later models don't support extended thinking, the mode requested with `thinking: {"type": "enabled"}`. Their refusal points to the controls that took its place, adaptive thinking and the effort level:

```text
"thinking.type.enabled" is not supported for this model. Use "thinking.type.adaptive" and "output_config.effort" to control thinking behavior.
```

**It reveals what kind of model answered.** This text comes from a model whose thinking is always on:

```text
"thinking.type.disabled" is not supported for this model. Use "thinking.type.adaptive" and to minimize thinking, set "output_config.effort" to "low".
```

Deleting the `thinking` field (`Thinking` in the C# and Go SDKs) clears it, and the request then runs with adaptive thinking.

**It points at a position.** Some models limit effort while thinking is off, and those models also refuse an effort change partway through a conversation:

```text
messages.N: output_config.effort 'low' differs from the 'high' in effect before it; effort cannot change when thinking is disabled on this model. Use effort 'high', or enable thinking.
```

`messages.N` locates the message that introduced the new level. The two ways out are holding a single level, `high` or below, or using adaptive thinking. The closing words "enable thinking" do not mean `"enabled"`, a value these models reject.

**It lists valid choices.** When a request includes an Anthropic-defined tool type that the model doesn't support, the message says the model `does not support tool types`, and the types that it does accept follow the words `Did you mean one of`. That format is shared by all Anthropic-defined tool types, not only computer use.